# Troubleshooting: prompt cache misses on follow-up requests

**Symptom.** An application using prompt caching on the Claude Messages API expects a follow-up request to reuse the cached prefix. The response usage instead shows tokens in `cache_creation_input_tokens` (written to the cache) where the developer expected them in `cache_read_input_tokens` (retrieved from it).

**Check the clock first.** The default minimum lifetime, or TTL, is 5 minutes, and each use of the cached content refreshes it. Timing begins when the request that writes or reads the entry starts, so generation time is deducted from the window. If a response takes 4 minutes to generate, about 1 minute of a 5-minute lifetime remains for the next request. When long responses may push the next request past expiry, switch to the 1-hour TTL.

**Check where the marker sits.** Writes happen only at the block carrying `cache_control`. If that block holds a timestamp or arbitrary user input, every request creates a fresh entry and none of them hits. Move the marker to the final block that never varies.

**Compare thinking settings.** Switching thinking modes, or changing the budget in extended mode, invalidates cached message prefixes. System prompts and tools can lose their cache too, since the thinking configuration is rendered into the prompt. A different `output_config.effort` value can have the same effect.

**Compare images and tool settings.** Caching works together with vision and tool use. The cache still breaks when a prompt goes from having no images to having them (or the reverse), and when tool use settings are modified.

After each fix, send the follow-up again and confirm that `cache_read_input_tokens` rises.